Anthropic's Wedia Group case study reports gains in both efficiency and quality after the company integrated Claude into its digital asset management (DAM) solution. On efficiency, the time needed for metadata generation, meaning the tagging of images with descriptive information, was reduced by 90%. On quality, the study says the accuracy and detail of image descriptions increased significantly, and it gives no figure for that increase.